**Python SDK, Claude API: how do I set the tier on a call and then see which one I got?**

Pass `service_tier` to `client.messages.create`, then read `message.usage.service_tier` on the result:

```python
client = anthropic.Anthropic()

message = client.messages.create(
    model="claude-opus-4-8",
    max_tokens=1024,
    messages=[{"role": "user", "content": "Hello, Claude!"}],
    service_tier="auto",
)
print(message.usage.service_tier)
```

The value `"auto"` lets this Claude Opus 4.8 request use Priority Tier when it's available and fall back to standard when it isn't. The printed field reports the tier that was assigned, such as `priority`.

Getting Priority Tier depends on your organization holding an existing capacity commitment. Service tiers are legacy, and those commitments are no longer for sale.